The chatbot lifecycle described in the Team Chat samples reference of the Zoom plugin for Claude has seven steps and is common to all the analyzed Zoom samples. First a user acts with a slash command, button click or message. Zoom then sends a webhook to the Bot Endpoint URL. The server verifies the signature, responds 200 immediately, and processes the request asynchronously. In step six it calls external APIs if needed, and in step seven it sends a chatbot message back to Zoom.